**What an Amazon Bedrock team should test separately**

A marina operator runs two Claude features on Amazon Bedrock: an agent that clicks through old berth-booking software, and an extractor that turns boaters' emails into JSON. The developer planning the move from Claude Sonnet 5.5 to Claude Sonnet 5.6 wants to know what is particular to this platform. Two differences are.

The clicking agent relies on computer use through the `computer_20251124` tool. Claude Sonnet 5.5 accepts that tool on Amazon Bedrock, but Claude Sonnet 5.6 returns a 400 error. The agent moves to the `computer_toolset_20260801` toolset, and its agent loop needs updating.

The extractor relies on structured outputs. With Claude Sonnet 5.6, a rare response that doesn't match the schema can have the stop reason `schema_enforcement_failed`, but Amazon Bedrock returns an error instead, for strict tool use as well. The marina's code therefore has to catch that error.